On eligible Team and Enterprise plans, an Owner has to turn the feature on before Claude Science can be used in Claude. Anthropic announced this availability in an update dated December 15, which was appended to the changelog entry of December 2, 2026 titled "Access to Claude Science is moving into Claude".